Before a budget meeting, a finance partner asks Leo how much the company's automation platform is being used and what depends on what. Leo owns the Tines 3B tenant and would rather not assemble the answer by hand.

With the Tines 3B connector from the Claude marketplace, Claude can pull usage and dependency reports, which is part of the connector's "Administer and report" capability. Its reporting tools include `get_ai_report`, `get_billable_usage_report`, `get_connectors_report`, and `get_dependencies_report`. Leo signs in with his own 3B account and asks Claude in the conversation for the usage report and the dependency report. Claude pulls them with his permissions, and he can carry the results into the meeting.